After the file-level analysis, the Claude Code Migration Kit's dependency-map prompt asks for a second cycle check. The file graph is condensed to the target language's crate, package or module boundaries, and cycles are looked for again at that level. The prompt explains that "a clean file graph does not mean a clean partition, and the partition is the level the compiler enforces."